`beta_agent_toolset` is one of the identifiers used with self-hosted sandboxes in Claude Managed Agents. The others in code are `EnvironmentWorker.run`, `EnvironmentWorker.handle_item` and `environments.work.poller(drain)`. The Anthropic CLI, `ant`, contributes two commands for the same feature:

```
ant beta:worker poll
ant beta:worker run
```

All of these names relate to the self-hosted sandbox option, the one declared with the config type `self_hosted`.